For frontend work, Claude Opus 4.8 generates distinctive, creative front ends from more minimal prompting guidance than previous models required. The goal of such guidance is avoiding generic patterns, the look that users call the "AI slop" aesthetic. With earlier models, Anthropic's recommendation was the lengthier prompt snippet found in the frontend-design skill. Claude Opus 4.8 needs less of that prompting to stay clear of generic output.